**Our backend is written in Rust. Which crate do I add for Claude, and is it a stable release?**

Add the `anthropic` crate from crates.io. It is the Rust SDK for the Claude API, and it is in beta, so weigh that status when you decide where to depend on it. Setup takes two Cargo commands:

```bash
cargo add anthropic
cargo add tokio --features macros,rt-multi-thread
```

The first command brings in the SDK. The second adds tokio, the async runtime, with the `macros` and `rt-multi-thread` features turned on. A first program marks its entry point with `#[tokio::main]` and awaits the API call, which is why tokio belongs in the project alongside the crate.